# Comparison: Acting on One Filter Versus One Thread in the Zoom Mail API

Email filters and email threads are both mailbox resources in the Zoom Mail API, as inventoried by the rest-api skill of the Zoom plugin in anthropics/knowledge-work-plugins. Reading and deleting a single item work alike for the two, but updating does not. The table gives each method with its operation ID, the name that identifies an endpoint.

| Action | One filter | One thread |
|---|---|---|
| Address | `/emails/mailboxes/{email}/settings/filters/{filterId}` | `/emails/mailboxes/{email}/threads/{threadId}` |
| Retrieve | `GET`, `get_email_filter` | `GET`, `get_email_thread` |
| Delete | `DELETE`, `delete_email_filter` | `DELETE`, `delete_email_thread` |
| Update | None listed | `POST` to `/modify`, `update_email_thread` |

**The shared pattern.** In both cases the item's ID is appended to the collection path. A filter is named by `{filterId}` and a thread by `{threadId}`, and each resulting address accepts `GET` to fetch the item and `DELETE` to remove it.

**The difference in location.** Filters belong to the Settings.Filters tag and sit beneath the `settings` segment, at `/emails/mailboxes/{email}/settings/filters`. Thread paths come directly after the mailbox placeholder.

**The difference in updating.** A thread is changed by sending `POST /emails/mailboxes/{email}/threads/{threadId}/modify`. Filters have no counterpart in the plugin's Zoom Mail API reference: its four Settings.Filters operations are list, create, get and delete, with no update among them.

The reference says its methods and paths are generated from the `paths` object of the official Zoom API Hub OpenAPI document, and all of them are relative to the base URL `https://api.zoom.us/v2`.